**`client.beta().models()` in the Claude Java SDK**

`client.beta().models()` gives access to the Models methods that send beta headers. For API version `2026-10-21`, they take classes from `com.anthropic.models.beta.models`, named like the non-beta ones. In `com.anthropic.models.models`, `ModelRetrieveParams` and `ModelListParams` have lost `betas()`, and their builders have lost `betas` and `addBeta`.

```java
import com.anthropic.models.beta.models.ModelListPage;
import com.anthropic.models.beta.models.ModelListParams;

ModelListPage page = client.beta().models().list(ModelListParams.builder()
    .addBeta(beta)
    .build());
```